A regulatory affairs specialist is preparing two protocols, one for an already approved infusion pump and one for an unapproved drug. He wonders which document to rely on when describing harms and gains for each.

The clinical-trial-protocol skill's FDA clinical protocol template, in anthropics/healthcare, gives the same rule for risks (2.3.1) and benefits (2.3.2). When a package insert or device labeling from a licensed or approved product is available, it should be the primary source. When the product is investigational, the Investigator's Brochure (IB) takes that role. For the pump he starts from its labeling, and for the drug he starts from the IB.

Relevant published literature can add information in either case. If the package insert, labeling or IB cannot describe the risks or benefits, the discussion comes from published literature and should be referenced appropriately.